A note that an agent creates with a shell command right next to its store directories, instead of inside one, never reaches a memory store. In self-hosted Claude Managed Agents sessions (beta), the worker syncs only the directories it mounted for attached stores. Attempting the same write through the worker's file tools is refused outright. Both behaviors apply to every location under `/mnt/memory/` that lies outside the store directories, an area that is not meant for temporary files.